**Why the built-in GitHub connector started asking before writes**

*Q: On our third-party Claude Desktop deployment, the GitHub connector now prompts for issue edits and Actions runs. I assumed allowing tools in `toolPolicy` silences everything?*

Not everything. v3.6556.1 (2026-10-22) made the built-in GitHub connector ask before every call of `issue_write`, `sub_issue_write`, `pull_request_review_write`, `add_reply_to_pull_request_comment` and five write tools that `toolsets` can enable. In that release, an exact `toolPolicy` key or `"*"` could still allow them. A later release made `pull_request_review_write` ask even when `toolPolicy` allows it.

`actions_run_trigger` was treated more strictly in v3.6556.1: it was changed to ask before every call whatever `toolPolicy` says. You can't remove that prompt through `toolPolicy`, but `toolPolicy` can still block the tool.